# Literal Obedience and the Price of Compensating Instructions

Prompts are usually tuned by repair. A Claude model skips a check, so the developer adds a sentence; it answers too briefly, so another goes in. Each addition fits the model of that moment. Because every model generation reacts to prompts in its own way, those sentences outlive their purpose once the application moves on, and they pile up.

Four forms are typical of this compensating text: the instruction "verify twice," the instruction "be maximally thorough," a step-by-step procedure marked as mandatory, and a reasoning scratchpad built by hand into the prompt. A newer model carries out such instructions to the letter. The result is additional tool rounds and additional writing, all billed, with accuracy no higher than before.

Anthropic observed this on a support-desk evaluation. Prompts written for Claude Opus 4.8 and sent unchanged to Claude Opus 5 made each ticket more expensive and left accuracy where it was. Once the same prompts were audited, Claude Opus 5 cost less than it had with the unaudited text and was more accurate too, by more than noise could explain.

Both improvements appeared because stale text does two kinds of damage. On Claude Opus 5, over-obeyed instructions were a money problem: dropping "verify twice" cut cost per ticket, with "be maximally thorough" close behind. Text that no longer fit the model was an accuracy problem: a retired thinking setting, rules that contradicted one another, and a scratchpad competing with the model's own thinking each gave accuracy back when removed.

A prompt audit, meaning a review of prompts against the model in use, is therefore counted as a free win. Run one against your current model now, and another each time the model changes.